**Where did the idea behind HumanLayer come from?**

It came out of database work. As Anthropic's November 2025 article on three Y Combinator startups recounted, Dexter Horthy was building autonomous AI agents to manage SQL warehouses when he noticed an obstacle to adoption. Companies weren't comfortable giving AI applications unsupervised access to sensitive operations like dropping database tables. That observation became HumanLayer's core insight: the most useful functions in any software are often also the riskiest, especially for non-deterministic systems powered by large language models (LLMs), whose output can vary from one run to the next.